# How to Build and Run a One-Skill Plugin in Claude Code

These steps produce a plugin whose single component is a greeting skill. You need Claude Code installed and signed in. Work from the directory where the plugin should live, such as `~/projects`. Any location is fine, since you give Claude Code the path when a session starts.

**1. Make the directories.** The `.claude-plugin/` folder is for the manifest, the JSON file that names and describes the plugin. Nothing else belongs in that folder, so `skills/` sits beside it.

```bash
mkdir -p my-first-plugin/.claude-plugin
mkdir -p my-first-plugin/skills/hello
```

**2. Save the manifest** as `my-first-plugin/.claude-plugin/plugin.json`:

```json
{
  "name": "my-first-plugin",
  "description": "A greeting plugin to learn the basics",
  "version": "1.0.0",
  "author": {
    "name": "Your Name"
  }
}
```

**3. Write the skill.** A skill is a directory under `skills/` with a `SKILL.md` file in it. Put this in `my-first-plugin/skills/hello/SKILL.md`:

```markdown
---
name: hello
description: Greet the user with a friendly message
disable-model-invocation: true
---

Greet the user warmly and ask how you can help them today.
```

**4. Validate before running.** This command checks the manifest and the skill's frontmatter:

```bash
claude plugin validate ./my-first-plugin
```

Success shows the manifest path that was checked and `✔ Validation passed`. If `✘ Validation failed` appears, correct the listed errors and repeat the command.

**5. Start a session with the plugin.** The `--plugin-dir` flag loads the plugin for this one session and does not install it:

```bash
claude --plugin-dir ./my-first-plugin
```

**6. Run the skill** inside the session, using the plugin name and the skill name together:

```text
/my-first-plugin:hello
```

The reply is a greeting. Later sessions include the plugin only when they are started with the same flag.